Before each Claude Code session, a freelance backend developer moves a secrets file out of his home folder and unsets a token variable, so that sandboxed commands can't see either one.

The setting `sandbox.credentials` replaces that ritual. It declares the credential files and environment variables to protect from sandboxed commands. The value is an object with the keys `preset`, `files`, `envVars`, `allowPlaintextInject`, `awsPairs`, and `sigv4`. Each entry names a file `path` or a variable `name`, plus a `mode` of `deny` or `mask`.

By default the setting is unset, and only the common credential locations that Claude Code hides by default are protected. The `preset` key controls that list. If his file lives elsewhere, he lists it under `files`, and the token goes under `envVars`. A `deny` on a file doesn't apply when filesystem isolation is disabled.